**Q: I was just made the person responsible for rolling Claude out at my company. Is there one place in Anthropic's help content meant for someone in my position, rather than for individual users?**

Yes. The Claude Help Center, at support.claude.com, has a collection called "Team and Enterprise plans." A collection is a group of help articles on one subject, and this one covers the organizational side of Claude: setting up your workspace, adding seats, and administering Claude across your organization. Those three jobs match what a rollout owner handles, so begin there. The direct address is https://support.claude.com/en/collections/9387370-team-and-enterprise-plans. The collection covers both the Team plan and the Enterprise plan.